**How does Ando use scheduled agents?**

Ando uses scheduled deployments in Claude Managed Agents, a feature that runs an agent on a cron schedule, to keep hiring and sales teams moving. Its agents autonomously watch channels for proposed next steps, follow up when those steps are due, and send meeting reminders. Ando says that most of its users prefer working with fewer agents rather than many, and that scheduled deployments let them bundle more capabilities into one autonomous agent. Its example is an agent that watches multiple sales and hiring processes, checks in with the right people for updates, and pushes next steps along.